**I'm new to this. My search tool hands back pages of document text, and Claude keeps working with it over several calls. Is caching worthwhile there?**

That is the situation where caching a tool result helps most. With the Claude SDK tool runner (beta), which runs your tools and sends their results back to Claude, you can mark a result with `cache_control` to enable prompt caching on it. The marker is particularly useful when a tool returns a large amount of data, such as document search results, that you want cached for subsequent API calls. In Python, you set it on a `tool_result` block, here called `block`:

```python
block["cache_control"] = {"type": "ephemeral"}
```

Placement varies by SDK: Go and Java set it on an inner content block, and the C# runner does not currently support adding it.